**Q: What network access options do sandboxes have in self-hosted Claude Managed Agents on Kubernetes? I assumed they're online out of the box.**

The default gives them no public internet. Sandboxes are the pods where an agent's shell and file tools run, and `egress.mode` in `cma-values.yaml`, the `cma-sandboxes` Helm chart's values file, decides what they can reach. It has three values:

| `egress.mode` | Reachable from a sandbox |
| --- | --- |
| `closed` (default) | Your servers and the dispatcher, with no DNS server |
| `publicInternet` | Your servers, the dispatcher, a DNS server, and the public internet |
| `gateway` | Your servers, the dispatcher, and the hosts that you list, through the egress gateway |

The dispatcher is the component that polls the server for work and gives each session a sandbox pod.